The vulnerability detection agent from the Claude Cookbook (April 2026), built with the Python Claude Agent SDK, is a response to two weaknesses of existing security tooling. Static analyzers produce so many false positives that reviewers stop reading the output, and fuzzers find nothing until someone hand-writes a harness for each entry point. The agent works differently: it reads the source code, reasons about which inputs could corrupt memory, and writes findings that a reviewer can act on. Running it on a real target requires authorization to assess that code.